Midway through tuning a Claude-powered wine pairing tool for a restaurant group, an engineer fixes a rubric that had penalized valid sparkling wine suggestions. His plan is to score only the next round with the corrected rubric and leave the five earlier scores alone.

That would compare numbers from two different graders. The hill-climbing workflow for Claude apps (`/claude-api hillclimb`) says a mid-run rubric change requires three steps: re-grade everything, quantify the shift, and decide with the user whether the existing rounds still stand. Re-grading runs on every variant from stored outputs, and old and new grades are compared before overwriting: how many cases moved, and whether the ranking changed.

If the previous best still leads baseline, the loop continues. If the ranking flipped or the lead collapsed to noise, earlier rounds were tuned to the wrong signal, and the proposal is to restart from baseline, with a before/after table.